Cutting the time to draft a case study from 2.5 hours to 30 minutes added up to a saving of 10 hours per week for one group of marketers building with Claude. Anthropic reported these numbers about its own staff in an article dated January 26, 2026, part of the "How Anthropic uses Claude" series. The team behind the result was Customer Marketing.